**WebRTC video in the Zoom Meeting SDK for Web**

WebRTC video in the Zoom Meeting SDK for Web is supported on Chrome under Windows, macOS, Android, iOS and ChromeOS, on Edge under Windows, and on Safari under macOS as well as WebKit-based browsers on iOS. Firefox does not support it. Some Android device models have specific limitations because of hardware variations. The browser support reference in the Zoom plugin, a partner-built Claude plugin for planning, building and debugging Zoom integrations, sets out this list.